# Five mistaken beliefs about Claude compaction and thinking blocks

The corrections below apply to compaction on the Claude API (beta, header `compact-2026-09-04`) with a model that has preserved thinking, for example `claude-sonnet-5-6`. Kept turns are the turns that follow the compaction block.

**"Any summary invalidates the thinking that comes after it."** `claude-sonnet-5-6` checks earlier thinking blocks against the conversation that produced them, which is called the prefix check. A summary does replace part of that conversation, but the check accepts it when the API wrote it.

**"The API accepted my block, so the thinking is fine."** Acceptance proves nothing about the thinking. When a condition is broken, later requests still take the block, and the kept thinking fails on the first one that sends it.

**"The compaction request never runs the check."** It runs the prefix check on the thinking blocks it carries. A modified `system` or `tools`, or an edited message, can fail it, and `prefix_mismatch_behavior` governs what happens next.

**"A block locks me into one configuration."** Later requests can use another `system`, `tools`, or model that supports on-demand compaction. The risk is that kept thinking can become invalid. To change `system` or `tools` safely, compact everything so nothing is kept, then change them on the next request. Alternatively, append the new instruction or tool change to `messages`.

**"Mid-conversation tool changes carry over automatically."** They need the `inline-tools-2026-09-15` beta header on the compaction request, which makes the block record them in `tool_changes`. Return the block unmodified, with that header on every request that includes it, and the API applies them each time. A block without the field is accepted but applies nothing, so the changes must be stated again.